The three normal-mode phases of the study-plan skill in Anthropic's claude-for-legal Law Student plugin each have their own content. The learning phase covers one subject per ~3-5 days, mixing outlining and reading with flashcards and a few MBE or essay questions on fresh material. The drilling phase raises MBE volume, adds essay practice, uses simulated conditions and rotates through all subjects. The review phase concentrates on the weakest subtopics recorded in `session_history`, the plan's log of completed sessions, along with full practice exams and light review of strong areas.